**What the automatic import in Claude Desktop began to carry over on 2026-10-08**

Scheduled tasks from Cowork and Code, along with Cowork artifacts, projects, memory and global instructions, joined Claude Desktop's automatic import in v2.31226.0 (2026-10-08). So did optional plugins that a user had on, provided they came from the organization's plugins directory or from a marketplace at the gateway's or bootstrap server's own address. Two items depend on other keys: uploaded plugins are left out when `userPluginUploadsEnabled` is off, and saved skills are left out when `skillCreationEnabled` is off. Computers that an earlier release had already moved were covered too. The managed setting responsible is `automatic3pImport`, part of `claudeAiImport`.